The owner of a jewelry store will allow a chat helper in her app on one condition: it must never be able to buy a necklace or charge a card by itself. Her developer has been trying to enforce that with stern wording in a prompt.

The shopping agent in Claude for commerce, an open-source reference blueprint to fork and adapt, settles this in its structure. The agent reaches the store's systems through one backend interface, which the developer implements over the catalog, cart, preferences, order, policy, and fulfillment services. That interface has no method that places an order and no method that moves money.

The agent can still fill a cart. After that it hands off to the store's own checkout, where the customer confirms a staged summary in the app.